**I added `set -e` to my shell hook to be safe. One HTTP error from `curl` and the session was blocked with no retry. Why?**

With `set -e`, your hook exits with the failing command's own status. In Claude Code self-hosted environments (public beta on Team and Enterprise plans), the orchestrator applies its exit-code contract to whatever the `spawn-runner` hook returns when asked to start an on-demand runner, and a status of 2 or higher blocks the session at the first failure. Plenty of ordinary failures fall in that range: `curl --fail` returns `22` on an HTTP error, and a command that isn't installed gives `127`. The session stays blocked until a user sends it a new message or an Owner selects **Retry** in the environment's **Activity** tab. An `EXIT` trap that converts such failures to exit 1 keeps them retryable.